**Did GitLab feel it had to trade away protection of its IP to get value from Claude?**

According to GitLab's own account, no. Taylor McCaslin, product lead for AI and ML tech at GitLab, said in Anthropic's case study: "Claude offers our team members a tool that feels like an extension of their work and expertise, allowing us to take on more complex tasks and deliver greater impact while ensuring GitLab's IP remains private and protected." IP here means intellectual property. The case study also reports that GitLab team members were taking on more complex tasks, using Claude as an extension of their capabilities.